A landscaper spends all day on job sites and opens her email at dusk to a wall of unread messages. She wants to know which ones need her tonight and which can wait. The inbox-manager skill in Anthropic's Small Business plugin, published in the knowledge-work-plugins GitHub repository, includes a triage rules reference for this job. It sorts an owner's email into three buckets. "Needs you" holds items the owner personally has to act on. "Drafted" holds messages with a reply already written and waiting for her approval. "Handled" holds things like receipts and newsletters. The reference says the whole value of the skill is that the first bucket is short and correct, so the list she reads first should be brief and should contain the right items.